Decision-relevant findings are the ones that belong in an eval audit report. They are the handful of issues that bear on the choice the eval's user is making, for example which of two Claude prompts or configurations is better. A report that lists every way the eval departs from an ideal buries those few items, so the report is neither exhaustive nor preachy.